**What kinds of Contact Center builds does the Zoom plugin for Claude sketch out?**

The Zoom plugin is a partner-built plugin in Anthropic's knowledge-work-plugins GitHub repository, meant for planning, building and debugging Zoom integrations. Its contact-center skill has a high-level scenarios file that outlines five Zoom Contact Center integration patterns, each given as a goal and a numbered flow:

1. An agent notes app inside Contact Center.
2. A web chat campaign launch.
3. Mobile chat and video with the native SDK.
4. A campaign-mode channel router.
5. A Smart Embed CRM integration, which puts the Contact Center softphone in a CRM.

The file is at `partner-built/zoom-plugin/skills/contact-center/scenarios/high-level-scenarios.md`.